**`claude_code.cost.usage`**

`claude_code.cost.usage` is the Claude Code OpenTelemetry metric for session cost, with the unit USD, and it increments after API requests. On v2.1.326 and later, the counter includes Claude Code's own auto mode classifier requests if you use credentials such as an API key, a cloud account, or an Enterprise `/login` sign-in. With those credentials, totals can step up after you upgrade.